A front-end developer at a travel company has built a Model Context Protocol (MCP) server that returns seat options as long text lists. She would like customers to click on something interactive, and she wants to talk to the people shaping how that works in MCP.

Her group is the MCP Apps working group, whose focus is the official extension for interactive user interfaces over MCP. Working groups are chartered teams that deliver concrete outcomes such as SEPs, extensions, and code, and an extension is what this one concentrates on. Ido Salomon, Liad Yosef, and Olivier Chafik lead it. Its Discord channel is `#mcp-apps-wg`, so that is the channel she looks for to follow the interactive interface work.